**Q: I accepted Claude Code's diff in VS Code, so I figured the edit was done. Then a message appeared about my editor not confirming a save in time. Isn't accepting the diff enough?**

Not when this message appears. After you accept a diff (the proposed set of changes) in VS Code, Claude Code can report `their editor did not confirm in time that it had saved their own changes to the file`. The wording refers to you and your editor: VS Code didn't confirm in time that your own changes to that file were saved.

Recovery takes two steps, in this order. First save the file in VS Code. Then ask Claude to make the edit again.